To react differently to each kind of event in a Claude Managed Agents (beta) session, Python code nests three constructs: an outer one that holds the stream open, a middle one that yields events one by one, and an inner one that picks a handler. They are `with client.beta.sessions.events.stream(session.id) as stream:`, `for event in stream:` and `match event.type:`. This example reports idles and ended workflow runs:

```python
with client.beta.sessions.events.stream(session.id) as stream:
    for event in stream:
        match event.type:
            case "session.status_idle":
                print(event.stop_reason.type)
            case "workflow_run.status_ended":
                print(event.result.type)
```